A hotel-booking team gave their agent a function of their own, one that checks room availability in their backend. Now they need to notice when the agent asks for it, and learn with which arguments.

Claude Managed Agents calls this a custom tool: a `type: "custom"` entry in the agent's `tools`, executed on the client side. An invocation arrives on the session's event stream as an `agent.custom_tool_use` event, with the tool's name in `event.name` and its arguments in `event.input`. In the TypeScript SDK, where `stream` comes from `client.beta.sessions.events.stream(session.id)`:

```typescript
for await (const event of stream) {
  if (event.type === "agent.custom_tool_use") {
    console.log(`Custom tool call: ${event.name}`);
    console.log(`Input: ${JSON.stringify(event.input)}`);
  }
}
```

Receiving the event is not by itself a reason to execute. The event's `evaluated_permission` field decides whether the client runs the tool: `"allow"` means run it, while `"ask"` needs a confirmation first.